Having renamed several Terraform addresses without trouble, the maintainer of a homework-feedback tool assumed the same trick would switch her Claude workspace from one resource type to another. She wanted `anthropic_workspace` to become `anthropic_beta_workspace` and started drafting a `moved` block between them.

That block won't work. In the Anthropic Terraform provider, `moved` changes a resource's address, but it can't change the resource's type. A plan that attempts a type change stops with this error:

```
Unable to Move Resource State
```

The conversion has its own procedure, published on the Terraform Registry reference page for `anthropic_beta_workspace` at https://registry.terraform.io/providers/anthropics/anthropic/latest/docs/resources/beta_workspace. She should drop the `moved` block and follow the steps there. Her earlier renames were a correct use of `moved`, since each of those resources kept its type and only changed its address.